One error covers two separate mistakes with the Claude API's beta advisor tool (`advisor_20260301`). A `400 invalid_request_error` comes back for an invalid pairing of the executor (top-level `model`) with the advisor (the tool's `model`). It also comes back when the advisor requires data retention, as Claude Opus 5.6 does, and the organization doesn't meet that requirement. A `claude-sonnet-5` executor with a `claude-opus-5-6` advisor is a valid pair, yet it still fails for such an organization. The fix in that case is setting the tool's `model` to `claude-opus-5-5`.